Filtering would normally be expected to shrink a total, yet adding `project_id` to a List User Activity request could yield a larger chat `message_count` for the same user. This possibility came with the Claude Enterprise Analytics API's project activity fix, scheduled for November 24, 2026 and applying to data from November 20, 2026 (UTC). In the unfiltered result, some of those project messages are counted in a different place, namely `chat_cowork_unified_metrics.sessions.message_count`.